**I never named any principal for some of my agents. Will `execution_identity` be null for those when I read them with `anthropic_beta_agents`?**

It won't be null. In the Anthropic Terraform provider (public beta), `items.execution_identity` on the `anthropic_beta_agents` data source is the execution principal for runs of the agent, meaning the identity those runs execute under, and it is always present. When runs carry no customer-named principal, its value is the service account form:

```json
{"type": "service_account"}
```

Every Claude Managed Agents agent in `items` therefore has an `execution_identity`, and this value is what you should expect for the agents where you did not name a principal.